**Q:** Our security lead wants one sign-off that says "Agent Skills are approved." If the platform passes review, doesn't that cover every Skill we deploy?

**A:** It doesn't. Enterprise governance of Agent Skills splits into two separate questions. The first is whether Skills are safe in general, which is a matter of platform-level security. The second is whether one particular Skill is safe, and a platform sign-off can't answer that. You vet each Skill before approving its deployment, using two tools: a risk tier assessment, which rates indicators such as code execution or network access as High or Medium concern, and a review checklist that a reviewer completes against the Skill's own files.